**Q: Where's the switch that enables the Admin API for a claude.ai Team plan organization? I've clicked through every settings page.**

There is none to find: the Admin API isn't available to organizations on the claude.ai Team plan.

Check whether your company also has a Claude Console organization. If so, you can use the Admin API with that Console organization, and its Admin API credentials (a Console Admin API key, or an access token with the `org:admin` scope) work with the beta Usage and Cost Analytics API. If what you have in the Console is only an individual account, it can't create an Admin API key. An organization has to be set up first at `platform.claude.com/settings/organization`.